Every time a flight-status bot opens an airline page, its handler sends back the full page text plus a list of tabs. The developer wonders how much a page load really has to report.

It has to report very little. In the browser use tool (`browser_toolset_20260801`) on the Claude API, a successful `navigate` call returns a short acknowledgment in a `text` block. When the navigation changed the tab's URL or title, the executor (the bot's code that drives the browser) adds a `browser_state` block, which reports tab titles and URLs. Reading the content is the job of other members, such as `get_page_text`.

The result may also carry an `image` block, typically a screenshot taken after the load, so a supported model such as `claude-haiku-5-5` sees the outcome without a separate `screenshot` call. Tab titles and URLs come from the page and count as untrusted input.